**`parent_organization_centralized_management_setup_updated`**

This Claude Compliance API activity type, returned by `GET /v1/compliance/activities`, records a change to the Centralized Management setup of a parent organization. It covers the setup being started or abandoned, a change to its proposed administrators, the force approval of its remaining organizations, and its completion. The `parent_organization_id` field names the parent organization whose setup changed, for example "parent_org_01HX...".